**Q: To see how much cloud recording our Zoom Video SDK account has used, I call `GET /videosdk/recordings`, don't I?**

That path does something else: it lists the recordings of an account (operation ID `recordingsList`) and belongs to the Cloud Recording tag. The cloud recording usage report is a separate operation in the Video SDK Reports group:

```
GET https://api.zoom.us/v2/videosdk/report/cloud_recording
```

Its operation ID, the identifier that the OpenAPI document gives each operation, is `vsdkReportCloudRecording`, and its summary reads "Get cloud recording usage report". Both entries appear in the Video SDK endpoint inventory of the partner-built Zoom plugin for Claude in anthropics/knowledge-work-plugins, which mirrors Zoom's official API Hub OpenAPI document.